Startup failures on self-hosted Claude Managed Agents 0.20.0 can trace back to header spelling, which this release handles differently from 0.18.0. An underscore is read as a hyphen, so `x_api_key` becomes `x-api-key`, a reserved name, and must be deleted. Two names whose only difference is `_` versus `-` become a repeat, so just one can stay. Either a reserved or a repeated name blocks the start, and the setting to fix before upgrading is `inference.headers`.